**Hi, first time doing this. The latency report has a "what was tried" part, and I'm unsure whether to write paragraphs there. Also, do ideas we never ran count?**

For a measured latency search on a Claude API workload (many changes weighed against each other on an eval), the options table fills the "what was tried" part. It has one row per lever, a lever being any change that might affect speed, such as caching or fast mode.

The test for getting a row is whether the lever was looked at, so ideas you considered and never ran do count. Give each of those the status "not tried" together with its reason, for example "not available" or "out of budget".